**Short, practical AI training for researchers**

A scientist who wants to learn AI-fluent working habits in small pieces can do so in lessons of 2 to 7 minutes each, the majority of which involve trying something directly in Claude. Forty such lessons, adding up to roughly 3 hours, make up the Claude Academy course called AI Fluency for Scientists, which is labeled beta. Anyone hoping for a credential should know that no completion badge is offered for finishing it.